An IT administrator at a university lab, Declan, tracks in a spreadsheet which set of access rules was applied to whom for Claude Code. The sheet falls behind whenever another administrator makes a change, and he wants a record that is not typed by hand.

Those rule sets are Claude Code agent proxy profiles, which are named, reusable bundles of access policy. Binding one to a scope applies its policy to Claude Code sessions in that scope, and the Compliance API logs it as a `ccr_agent_proxy_profile_bound` activity:

```
GET /v1/compliance/activities?activity_types[]=ccr_agent_proxy_profile_bound
```

Every such activity carries `profile_id` (for example "capp_01HX..."), `scope_id`, which identifies what the profile was bound to, and `scope_kind`. The kind is one of "organization", "environment", "account", or "agent". Removals appear separately as `ccr_agent_proxy_profile_unbound`, so Declan reads both types when he rebuilds his sheet.